Usage of Claude Platform on AWS from Claude Desktop on 3P is billed to a workspace. To find that workspace's ID, open the AWS Console and go to Claude Platform on AWS > Workspaces, then enter it in `inferenceAnthropicAwsWorkspaceId` ("Workspace ID"). The workspace also belongs to an AWS region, which goes in `inferenceAnthropicAwsRegion` ("Workspace region"). These two string keys of the managed configuration have been supported since 19.9903.0.